A Claude for Government organization that finished setup can later have a required item become incomplete again, for instance when a spend cap is set too low. The organization admin portal signals this without anyone asking, by showing the setup banner again. This is the same notice, **A few steps remain before your team can use Claude**, that disappeared when all required items were first completed.